# Worked Example: A Claude Code Action Job That Uses Workload Identity Federation

This job runs Claude Code Action with Workload Identity Federation, the method that swaps a GitHub OIDC token for a short-lived Anthropic access token. The values are placeholders.

```yaml
jobs:
  claude-response:
    runs-on: ubuntu-latest
    permissions:
      contents: write
      pull-requests: write
      issues: write
      id-token: write # required: used to fetch the GitHub OIDC token
    steps:
      - uses: anthropics/claude-code-action@v1
        with:
          anthropic_federation_rule_id: fdrl_xxxxxxxxxxxx
          anthropic_organization_id: 00000000-0000-0000-0000-000000000000
          anthropic_service_account_id: svac_xxxxxxxxxxxx
          # Optional when the federation rule targets a single workspace:
          anthropic_workspace_id: wrkspc_xxxxxxxxxxxx
```

**The permissions block.** The job grants write access to contents, pull requests and issues. The fourth entry, `id-token: write`, is mandatory for federation, because the action needs it to fetch the GitHub OIDC token. The default GitHub App authentication path already requires the same permission.

**The inputs.** Three inputs name the federation rule (`anthropic_federation_rule_id`), the organization (`anthropic_organization_id`) and the service account (`anthropic_service_account_id`). The fourth, `anthropic_workspace_id`, may be dropped when the federation rule targets a single workspace.

**Why the values are written in plain text.** All four are identifiers and not credentials. They can sit directly in the workflow file, as they do here, or they can be kept in repository variables.

**What is deliberately missing.** The `with:` block contains neither `anthropic_api_key` nor `claude_code_oauth_token`. Neither should be set next to the federation inputs, since a static credential takes precedence and federation would then not be used.